Benjamin Torralbo, who built the home repair app MaestrIA for Anthropic's Built with Opus 4.7 Claude Code hackathon without prior programming experience, described his role as site foreman overseeing Claude's technical execution. "Before writing any feature, I asked Claude Code to design the specs, the staged action plan, and the security model: input sanitization against prompt injection, rate limiting, origin validation, and Zod schemas as the single source of truth," he said. "Then I reviewed each feature diff by diff."